**Q: I assumed the lost-to-follow-up part of a trial protocol only needs a definition of who counts as lost. Is that all the FDA template in anthropics/healthcare wants there?**

No, it wants more than that. In the FDA clinical protocol template bundled with the clinical-trial-protocol skill, Section 7.3 (Lost to Follow-Up) says the protocol should describe both the nature and the duration of study follow-up. It also asks authors to describe their plans to minimize loss to follow-up and missing data. The template explains why: when participants are lost, information important to evaluating the study's endpoints goes with them, which makes the validity of the study a potential issue.